**How to get unstuck on TODO 5 or TODO 6 in the Research Desk workshop**

The Research Desk, in Anthropic's anthropics/cwc-workshops repository, is a Claude Managed Agents workshop in which a head-of-research agent dispatches one filing analyst per ticker. Each analyst is graded by an outcome rubric and writes what it learned into a shared memory store that the desk keeps forever. Parts of the app are left as numbered `TODO(workshop-N)` stubs for the participant to complete. These steps apply when the stub for the memory mount or the outcome kickoff will not come together.

1. Identify the file from the TODO number. TODO 5 is the memory-store mount on analyst sessions, and it belongs to `src/lib/analysis.ts`. TODO 6 is the `user.define_outcome` kickoff, which belongs to `src/lib/sessions.ts`.

2. Find the matching finished file in the workshop's solutions folder, `research-desk/solutions`, under the same path.

3. Choose between two ways of using it. One is to compare the unfinished app file with the solution and carry on writing the code yourself. The other is to copy the solution file over the one in the app, replacing the stub.

4. Make sure that the change lands in the app's own file. The copies in the solutions folder are excluded from the app's build. They are reference material, not code the server runs, so a finished `src/lib/sessions.ts` that exists only in that folder has no effect on the running desk.

The full guided walkthrough is in the workshop's `WORKSHOP.md`. The repository describes The Research Desk as workshop sample code that is not maintained and not accepting contributions.